**The Claude Console's Workspaces page on Claude Platform on AWS**

**Workspaces** in the Claude Console displays an organization's per-region workspaces on Claude Platform on AWS. Users signed in with the Admin role can additionally create, rename, and archive workspaces from it. Apart from spend limits, the page operates through the AWS gateway. For Admin and Developer alike, the IAM policies of the signed-in principal decide what can be viewed and managed there.